A managing director's executive assistant is blocking out his calendar for the next few months. A new sale process is starting, and she asks the team which days matter enough to be written down from the outset.

The deal-tracker skill, from the investment-banking plugin in Anthropic's anthropics/financial-services repository, answers with six key dates that Claude captures for each deal during setup:

- the engagement date
- CIM distribution, when the Confidential Information Memorandum goes out
- the IOI (indication of interest) deadline
- management meetings
- the final bid deadline
- the target close

Two of the six are deadlines, one for IOIs and one for final bids. The last is listed as a target close, so it records when the deal is aimed to finish. These dates sit alongside the deal's name, client, type, role, size, stage and team.